**What are the three items in the `file` tuple?**

*Anthropic Python SDK, Files API. I saw an image upload that passes a tuple. What's in it, in what order, and where is the ID?*

The order is filename, file object opened in binary mode, then media type:

```python
client = anthropic.Anthropic()

with open("vision-example.jpg", "rb") as f:
    file_upload = client.files.upload(file=("vision-example.jpg", f, "image/jpeg"))

image_block = {
    "type": "image",
    "source": {"type": "file", "file_id": file_upload.id},
}
```

The `"rb"` mode provides the binary file object. The upload call returns an object, and its `.id` attribute is the value that belongs in `file_id`. Place `image_block` in the `content` list of a `user` message sent with `client.messages.create`.

File sources are unavailable on Amazon Bedrock and Claude Models on Google Cloud (Google managed), where images have to be base64-encoded.